Housekeeping scripts that look for a way to delete old agents in Claude Managed Agents won't find one. The API has a single operation that ends an agent's life, and its effect is permanent: every new session is blocked from referencing that agent, and nothing restores it. A production agent swept up by such a script could no longer start sessions, so routine cleanup must leave production agents alone. The operation in question is archive, called as `POST /v1/agents/{id}/archive`.